**Q: New to this. How does Claude know what my channel's messages mean or how to answer them? Is there somewhere I explain that?**

Yes, in the `instructions` string of your MCP `Server` constructor. It's recommended for Claude Code channels (in research preview), and Claude Code hands it to Claude as context when the server connects. Events arrive wrapped in a `<channel>` tag, so use the string to cover four things:

- which events to expect
- what the `<channel>` tag's attributes mean
- whether Claude should reply
- if so, which tool to call and which attribute to pass back, such as `chat_id`

A short TypeScript example for a two-way channel:

```ts
instructions: 'Messages arrive as <channel source="your-channel" ...>. Reply with the reply tool.',
```

For a one-way channel, say that no reply is expected.